**Can I just switch Enterprise Frontier Safeguards on for our Default Workspace and limit it to one model?**

Neither part of that plan works on Claude Platform. The Default Workspace can't use Enterprise Frontier Safeguards (EFS, in beta) at all, so you need a different workspace for it.

The scope is also the workspace, not the model. Once you turn EFS on for a workspace, it applies to every request to every model in that workspace. To have EFS cover only part of your traffic, split the traffic across separate workspaces: send the requests that should be covered to a workspace with EFS on, and send the others to a workspace without it.